**Q: I'm new to Claude Managed Agents. I have a `for await` loop over the session's event stream. How do I know when to stop reading?**

Two events should end the loop. The first is `session.status_terminated`. The second is `session.status_idle`, but only when its `stop_reason.type` is something other than `requires_action`. An idle event with `requires_action` is not an exit, so keep reading. With the TypeScript SDK:

```ts
const stream = await client.beta.sessions.events.stream(session.id)

for await (const event of stream) {
  if (event.type === 'session.status_terminated') break
  if (
    event.type === 'session.status_idle' &&
    event.stop_reason.type !== 'requires_action'
  ) break
}
```